**How much cheaper counts as cheaper in a Claude cost search?**

The candidate must be strictly cheaper than the incumbent configuration by more than a margin you registered before round 1. That is the cost-margin adoption gate, and any saving inside the margin fails it. The comparison is measured at your stated pricing basis, meaning which price sheet you use, whether costs are cache-adjusted, and whether promo or standard rates apply. Fix that basis up front, because the reported cost of the same run can diverge severalfold from one basis to another.